# A pairing conversation about `approve` and `run_custom_tool`

Two engineers are wiring an interactive terminal tool to Claude Managed Agents (beta) with the Anthropic Rust SDK.

**Priya:** I called `client.beta().sessions().create(params).await?` with my `SessionCreateParams`, and I have `session.id`. The event loop mentions `approve` and `run_custom_tool`, but I can't find either in the crate.

**Tom:** Those are ours to write. The loop streams the session's events over SSE, and it hands certain tool calls to those two functions. Each gets the tool name plus the input as a `serde_json::Value`, so run `cargo add serde_json` first.

**Priya:** What triggers `approve`?

**Tom:** Our agent uses the `auto` permission policy, where a call can pause for approval. `approve` says whether it goes ahead. It can ask a person or apply a rule we define. You'll be at the terminal, so ask:

```rust
fn approve(name: &str, input: &serde_json::Value) -> bool {
    println!("Allow {name} with input {input}? (y/n)");
    let mut answer = String::new();
    std::io::stdin().read_line(&mut answer).is_ok() && answer.trim() == "y"
}
```

**Priya:** Returning `true` every time would spare me the prompts.

**Tom:** Never allow every paused call. And if we later run this with nobody watching, `approve` should deny instead.

**Priya:** And the other function?

**Tom:** `run_custom_tool` produces a `String`, which the loop sends back as the result of a custom tool call:

```rust
let output: String = run_custom_tool(name, input);
send(UserEvent::user_custom_tool_result(id, output))
```

There, `UserEvent` is our alias for `BetaManagedAgentsEventParams`, `id` identifies the call, and `send` is a closure that sends an event to the session identified by `session.id`.